The volunteer secretary of a community garden board is tired of typing up recaps after every online meeting. He asks the member who maintains the board's Windows meeting app, built on the Zoom Meeting SDK, whether the app could leave behind something written.

The AI Companion feature that fits is `SMART_SUMMARY`. In the Zoom Meeting SDK for Windows it provides an AI meeting summary, and the asset it generates is a summary document. These summaries capture key points, action items and decisions.

The feature must be enabled in Zoom account settings, starting it takes host privileges, and the meeting has to be in progress. The developer uses the current helper and avoids `GetMeetingSmartSummaryHelper()`, which is deprecated:

```cpp
IMeetingAICompanionController* aiCtrl = meetingService->GetMeetingAICompanionController();
if (!aiCtrl) return;

IMeetingAICompanionSmartSummaryHelper* summaryHelper = 
    aiCtrl->GetMeetingAICompanionSmartSummaryHelper();
if (!summaryHelper) return;
```